**Q: I posted an OpenShell proposal with several rules and got a 202 back. So all of them are now queued for review, right?**

Not necessarily. In NVIDIA OpenShell, the 202 response to `POST /v1/proposals` carries two arrays. `accepted_chunk_ids` holds one ID for each operation that the gateway accepted, and `rejection_reasons` holds one entry for each operation that the gateway refused at submit time. Together the two arrays account for every operation you sent.

Anything listed in `rejection_reasons` was turned down before any human review, so no developer has looked at it. The OpenShell Policy Advisor guide from v0.1.2 tells the agent to fix those refused operations and resubmit them before it waits on the rest.